**`joinSession()` and `leaveSession()` in the Zoom plugin's example**

`joinSession()`, in the complete Zoom Video SDK for Web example of the Zoom plugin in Anthropic's knowledge-work-plugins repository, runs a fixed order after `client.join()`. It gets the media stream, sets up event listeners, starts the user's own video and audio, renders that video, and finally renders existing participants. `leaveSession()` exits with `await client.leave()`.

```javascript
await client.join(topic, signature, userName);
stream = client.getMediaStream();
setupEventListeners();
await stream.startVideo();
await stream.startAudio();
// attach own video here
await renderExistingParticipants();
```